**Three kinds of file behind Chain 1: a comparison**

`rfq-to-quote`, the skill that serves as Chain 1 of Anthropic's Claude for Manufacturing plugin in the anthropics/claude-plugins-official repository, depends on files outside its own folder. Among them are member skills, contracts and tool guidance, and each kind does a different job.

| Kind | Files | What they settle |
|---|---|---|
| Member skills | SKILL.md of `customer-inquiry-intake`, `data-consolidate`, `quote-build` | How each member's steps are run |
| Shared contracts | `../../shared/contracts/intake-form.md`, `../../shared/contracts/geometry-estimate.md` | What the handoff and the output of step 7 contain |
| Tool guidance | `../design-space-explore/reference/cad-adapter.md` | How calls to Autodesk Fusion are made |

Member skills carry out whole stretches of the chain. The three listed are the chain's membership, and the design step falls outside them because `rfq-to-quote` performs it itself.

Contracts define what passes between stages. The intake form contract specifies the handoff, and `geometry_path`, `bid_decision_state` and `inquiry_state` are among its fields. The geometry estimate contract specifies the output of step 7, where the internal estimating model is built, along with what Gate 3 moves. Gate 3 is the approval point at which the estimator confirms or declines that model.

Tool guidance is tied to a precise moment. Claude is told to load the CAD adapter file in step 7, ahead of the first call to Fusion. The file covers the calls for creating a model from scratch, saving as new and importing a STEP file, and it lists the connector behaviors that cause them to break. Although Chain 1 uses it, the file sits in the reference folder of `design-space-explore`, which is not one of the three members.